**I'm about to build my first skill for Claude and there's a pile of documentation. Where should I begin?**

Begin with the Best Practices Guide. That is the advice in the resources chapter of Anthropic's Complete Guide to Building Skills for Claude: first-time skill builders should read the Best Practices Guide first and then turn to the API docs whenever they need them. In other words, the API documentation serves as a reference to consult along the way, and it is not the suggested entry point. The same chapter lists the Best Practices Guide among Anthropic's official resources, alongside the Skills Documentation, the API Reference and the MCP Documentation.